Same-basis ratios are cost comparisons between two Claude model × effort cells (each a model at one effort level) whose costs were computed with the same accounting method. They are more robust than absolute cost figures. An eval harness's ledger may treat cache reads and writes differently from Claude API billing, which can shift a reported absolute materially, whereas two cells priced by one method still compare like-for-like.